**Canopy build plan: smart features**

The smart features in Canopy's build plan are automatic defaults and remembered choices for the JIRA-like app. The issue key is auto-generated from the project key plus a counter, and the reporter is auto-set to the current user. In the create modal, the summary field is auto-focused and the last used project is remembered. View preferences (sort, filter, group) are remembered too. The plan is `prompts/canopy/BUILD_PLAN.md` in Anthropic's archived `riv2025-long-horizon-coding-agent-demo` repository.